**Q: Adding attachments to a Zoom Video SDK web chat. Anything to verify before uploading?**

Check `chatClient.isFileTransferEnabled()` before sending any file. The chat guide in the partner-built Zoom plugin (anthropics/knowledge-work-plugins) lists this check among its key points for the Zoom Video SDK for Web. Here `chatClient` is the object returned by `client.getChatClient()` after joining a session. The guide's `ChatManager` class shows the check in its `sendFile` method, which throws when file transfer is off and also compares the file's size with the `maxFileSize` setting:

```javascript
async sendFile(file, receiverId) {
  if (!this.chatClient.isFileTransferEnabled()) {
    throw new Error('File transfer is disabled');
  }

  const settings = this.chatClient.getFileTransferSetting();
  if (file.size > settings.maxFileSize) {
    throw new Error(`File too large. Max: ${settings.maxFileSize} bytes`);
  }

  return await this.chatClient.sendFile(file, receiverId);
}
```